**Prompt review: better spend and adoption questions for Claude's analytics chat**

These review notes cover draft questions for analytics chat, the Claude Enterprise plan feature that answers plain-language questions about an organization's usage with a chart and a summary.

**Draft: "Show me daily spend."** The author wanted March. With no range stated, analytics chat covers the last 30 days. Revised: "Show me daily spend for March." Wording such as "since January 1" or "year to date" sets other windows.

**Draft: "Is our cost per active user too high?"** Cost per active user is a supported spend metric, but in analytics chat Claude won't judge whether a number is good or bad for your organization. Its summary reports direction and magnitude, for example "spend dropped roughly 40% starting March 12." Revised: "What's our cost per active user?" followed by a request to compare against a prior period.

**Draft: "How are we doing?"** Claude matches each question to the closest supported query, so the reviewer suggests naming the metric. Supported adoption questions include "Show me daily, weekly, and monthly active users," "How did our key metrics change week over week?" and "Is our stickiness going up or down?" Supported spend questions include "Break down spend by model," "Compare spend on Claude vs Claude Code," and "What will we spend this month at the current rate?"

**Draft: "Break down spend by model, year to date."** The wording is fine, but the author reports repeated timeouts. Queries can take up to two minutes for large organizations. If one keeps timing out or shows raw data instead of a chart, shorten the date range, or contact support with a screenshot of the result.